# Briefing for a Collaborator Joining a Project Planned with Skill 9

**Background.** The project lead has used the scientific-problem-selection meta-framework, Skill 9 in Anthropic's bio-research plugin, which takes a research idea through Skills 1-8.

**What the first conversation should cover.** The framework advises the lead to share the 1-page summary (Skill 8), highlight where the collaborator's expertise fits (Skill 4), show the risk mitigation plan (Skill 2) and discuss impact potential (Skill 3).

**How the plan is maintained.** The Living Documents Protocol is the framework's update schedule. Each month the lead updates the Decision Tree, logs adversities and responses, notes new papers or competition, and adjusts the timeline if needed. Each quarter the lead reviews the Risk Matrix and marks tested assumptions, reassesses impact, checks that the Parameter Strategy is still optimal, and updates the Integrated Plan.

**How the framework measures its success.** Skill 9 lists indicators at three horizons:

- *Immediately:* a clearer vision, honest risk assessment, contingency plans, compelling communication materials, a project aligned with the researcher's values, and confidence in the chosen problem.
- *At 6 months:* faster major decisions, productive handling of adversity, no existential crises, regular Level 2 evaluation (strategic review as opposed to execution alone), and a project that is on track or pivoting smartly.
- *At 2 years:* published results or strong progress, avoidance of dead ends, multiple high-quality options at decision points, skills developed as planned, and a career aligned with goals.

Time well-spent closes the 2-year list, and Skill 9 labels it "the ultimate measure".